Renzo maintains a Model Context Protocol (MCP) server and keeps meeting the same gap. Developers at several other companies have described it too, and each team has patched around it with its own workaround. He wonders whether the MCP project has a way to get these people building one answer together.

A working group fits this case. In the MCP project, a working group is formed when a widely acknowledged problem needs coordinated work. Both halves of that condition matter: many people recognize the problem, and solving it takes joint effort. A working group's purpose is to build a concrete solution, with outputs such as Specification Enhancement Proposals (SEPs) or reference implementations. Had Renzo only wanted to identify and discuss the problem, an MCP interest group would have matched that purpose instead.